**Extracting values from a document with a source for each, using Claude**

Suppose an application needs field values from a document and a supporting passage for every one. The Claude API rejects structured outputs combined with citations, so the structure has to be built in the developer's own code. Enable citations on the document, ask a supported model such as `claude-opus-5-6` for one line per field, and parse those lines afterward. A prompt requesting two fields in this line format reads:

```text
Extract these fields from the document: grass_color, sky_color.
Answer with one line per field in the form "field: value", and cite the document for each line. After the colon, write only the value, with no explanation or quotation.
```